**Zoom REST API endpoints do not share one paging method**

Fetching a multi-page result from Zoom's REST API works differently depending on the endpoint being called. One group of endpoints relies on the pair `page_number` and `page_size`. Another group relies on `next_page_token`. This split is recorded under the "Pagination" heading of `common-issues.md`, the REST API troubleshooting guide in the Zoom plugin for Claude, which lives at `partner-built/zoom-plugin` in Anthropic's knowledge-work-plugins GitHub repository.